**`starting_date` on Get Plugin Usage**

`starting_date` switches the Claude API endpoint `GET /v1/organizations/analytics/plugins` into range-rollup mode, as on the `/skills` endpoint. In that mode the response has one row per entity, aggregated over the whole range. The value is the inclusive start of the range, a UTC date in YYYY-MM-DD format no earlier than 2026-01-01. A request may use `date` or `starting_date`, but not both.

```
GET /v1/organizations/analytics/plugins?starting_date=2026-02-01
```